**Q: Backup load errored out on self-hosted Claude Managed Agents. Do I clean up the half-loaded `_restored` database by hand before retrying?**

That depends on your platform, but in both cases you fix whatever caused the error first.

On Kubernetes, the cleanup is manual. Drop the second database:

```sql
DROP DATABASE <database>_restored;
```

After that, repeat the step that creates `<database>_restored` and the step that loads the backup into it with `pg_restore`.

On Docker Compose, no separate cleanup is needed. The load command starts with `DROP DATABASE IF EXISTS ${POSTGRES_DB}_restored` before it creates the database, so once the cause is fixed you simply run the same command again.